A legal-tech team runs a contract review assistant that resends a long agreement with every question. Their bill crept up last week, and they suspect that cached prompts are no longer being reused. One engineer proposes commenting out parts of the request one at a time until the savings return.

Cache diagnostics on the Claude API replaces that trial and error. It is built for unexpected misses in prompt caching, the feature that reuses the identical beginning (prefix) of a recent prompt. The team sends a `diagnostics` object with each request and sets `previous_message_id` inside it to the `id` of the previous response. The API compares the two consecutive requests and reports where the prefix diverged: the model, the system prompt, the tools, or the message history. With that answer, the team can go straight to the code that builds the offending part and fix the root cause.